# Briefing: Anomaly Flagging in Anthropic's payroll-prep Skill

**Subject.** The payroll-prep skill, part of the small-business plugin in Anthropic's anthropics/knowledge-work-plugins repository, describes its anomaly-flagging step as "the core of the skill." Claude runs the full check kept in `reference/anomaly_rules.md`, a file that also covers mid-week rate changes, multi-job days and shifts crossing midnight, and surfaces everything the check finds.

**What a flag contains.** Every flag gives the person's name, the date and what specifically looks wrong.

**What gets flagged.**

1. Missing punches (clock-in or clock-out records) and shifts with no clock-out
2. Overtime above the person's normal pattern, with both numbers shown
3. Zero hours for someone who normally works
4. Hours well above what the schedule called for
5. Rate changes since the last run
6. Duplicate or overlapping entries
7. PTO taken beyond the available balance
8. Someone paid last period who is absent from this one
9. A new person who appears with no hire record

**Who fixes them.** Flags go to the business owner and are never corrected silently. The skill's reasoning is that a missed punch has a real answer known only to the employee and the owner, and that a plausible guess turns into a wrong paycheck that looks correct on the report.

**How they are resolved.** Claude takes the owner through the flags individually. For each one it covers what was found, what leaving it alone would mean, and what the owner wants done, and then it records the answer and applies it. The skill forbids rolling the flags into a single "looks good?" question, on the grounds that each one is a person's pay.